**A request that worked a minute ago now fails**

A travel itinerary planner sends a request to the Claude API and receives HTTP 500 with the error type `api_error`. The same payload succeeded earlier, and the developer begins combing through the JSON for a mistake.

A 500 Internal Server Error points to Anthropic's side. Its causes are a temporary Anthropic service issue or a bug in API processing. A malformed request belongs to a different error, the 400 `invalid_request_error`.

The 500 is retryable. The planner should send the request again with exponential backoff, waiting longer after each failed attempt. The Anthropic SDKs do this automatically for 5xx errors, with a default of `max_retries=2`, while a raw HTTP client needs its own backoff loop. If the 500 persists after retries, the developer should check status.anthropic.com.